**Q: A colleague told me the Kick plugin for Claude only has lookup tools, so nothing for taking action on the ledger. True?**

Your colleague is mistaken. The Claude marketplace listing for Kick, an accounting ledger, says the plugin can "Search, categorize, edit, and report in Kick," and it names seven action tools. You can spot them by the `_act` ending:

```
transactions_act
transactions_transfer_matches_act
transactions_document_links_act
categories_act
classes_act
counterparties_act
rules_act
```

Three of the seven concern transactions: a general one, one named for transfer matches and one named for document links. The other four are named for categories, classes, counterparties and rules, each of which also has a matching `_query` tool, such as `categories_query` or `rules_query`.